**Who should own a `foreign_prefix` ticket: the people who wrote our compaction code or the people who wrote session storage? We're on Claude Opus 5.5.**

Give it to session storage. Under the Claude API's preserved-thinking check, each `thinking` block has a `signature` that records the conversation that produced it. A failure reported as `kind=unrelated` with `pattern=foreign_prefix` says the block came from a different conversation altogether. Nobody rewrote an earlier turn. Your app loaded thinking from one conversation into a request for another, which is a bug in how sessions are keyed. Look at the key used to save and fetch transcripts, find out how two conversations end up sharing it, and fix that key. Changes to compaction or truncation logic won't address the cause.